A publisher runs a manuscript editing tool on Claude and has a Premium Azure vault ready. Its engineer wants one command that makes a narrowly scoped key and marks it as belonging to the company's Anthropic organization.

For customer-managed encryption keys (CMEK) with Azure Key Vault, this Bash command does both:

```bash
az keyvault key create \
  --vault-name <your-vault-name> \
  --name <your-key-name> \
  --kty oct-HSM --size 256 \
  --ops wrapKey unwrapKey \
  --tags anthropic-org-<ORGANIZATION_UUID>=true
```

It creates a 256-bit AES key, which requires a Premium vault. The `--ops` flag limits the key to wrapping and unwrapping, and `--tags` adds the organization tag. `<ORGANIZATION_UUID>` is the Anthropic organization ID in lowercase, without `org_`.

For an RSA key, replace `--kty oct-HSM --size 256` with `--kty RSA-HSM --size 3072` in a Premium vault, or with `--kty RSA --size 3072` in any vault.